An application that enables server-side fallback only for certain turns will break a Claude API message thread (beta, header `message-threads-2026-08-12`). If the create request and the second turn have no fallback configuration and the third turn adds one, the third request fails with a 400. The reverse fails too, when a later turn leaves the configuration out. Editing its value between turns is accepted. The error comes before the model runs, uses no tokens and leaves the thread unchanged. The field is `fallbacks`, and the error code is `thread_fingerprint_mismatch`.